While reviewing two shell scripts that pull each employee's Claude token totals, a developer named Olu notices that one sends a dated header and the other does not. He wonders whether the second script is missing something mandatory.

Both scripts call the Claude API's Get Per-User Token Usage endpoint, a legacy report for Claude Enterprise organizations that requires an API key with the `read:analytics` scope. On this endpoint the `anthropic-version` header is optional, so the second script is not missing a required header. A request that includes it can send the value `2026-10-21`:

```bash
curl -G https://api.anthropic.com/v1/organizations/analytics/user_usage_report \
    -H 'anthropic-version: 2026-10-21' \
    -H "Authorization: Bearer $ANTHROPIC_API_KEY" \
    -d 'starting_at=2026-09-01T00:00:00Z'
```

Olu can add the same header line to the second script to make the two match. New integrations should target `GET /v1/organizations/analytics/usage` in the Usage and Cost Analytics API.